**What's the reliable way to find a company's SEC filing, according to the earnings-analysis skill, and which form should I be after?**

Search by ticker symbol. The workflow of the earnings-analysis skill, part of the earnings-reviewer plugin in Anthropic's anthropics/financial-services repository, advises this because the name that a company files under may differ from its common name. Its example is "Meta Platforms, Inc." versus "Facebook." A ticker search finds filings reliably despite that difference. The form depends on the quarter. The workflow tells Claude to look for the most recent 10-Q, which is the quarterly filing, or for the 10-K, the annual filing, when the quarter in question is Q4.